Thinking, tool calls and tool results do not have to fit the response schema in a Claude API request. Only the direct output does. For example, `claude-opus-5-6` can think through a sales email with no format imposed on that thinking, then give a final response that is JSON in the requested shape. The schema with this limited reach is the one sent in `output_config.format`, the JSON outputs feature within structured outputs.